**Q: We have `skillScanningEnabled` on. Does it look at plugins people upload, or only skills? Also, a colleague wants to save a skill with a compiled Python library.**

Claude Desktop v20.10192.0 (2026-12-29) widened these security scans in third-party (3P) deployments so that they covered plugins that people upload.

Your colleague's case changed in the same release. Skills with compiled Python or Node libraries could be saved from then on, and they came with a caution. Cautions became rarer for another group of files: most Office files and databases no longer brought one, although "most" leaves room for some that still did.